# Managed Agents on Claude Platform: The Four Primitives

An agent loop is the cycle in which a model picks a tool, the tool runs, and the result goes back to the model until the task ends. A managed agent is that loop hosted on Anthropic's infrastructure rather than on the developer's own server. The developer describes the agent one time, supplies an environment for it to work in, starts a session, and streams events back while the work proceeds. Every API account has managed agents turned on by default, and no special access is required.

Four primitives make up the model, and they come in order:

| Primitive | What it holds |
|---|---|
| Agent | The persona: model, system prompt and toolset. It can be reused across many runs. |
| Environment | The place where the agent runs, cloud or self-hosted, along with networking configuration. |
| Session | One run of an agent inside a given environment. This is the unit of work. |
| Events | Messages flowing in and out: the agent's actions, tool calls, results and replies. |

The build sequence follows the same order: create an agent, create an environment, create a session, send events in, and stream events out. No `while` loop appears in the application. The app sends and reads events, and Anthropic takes over the loop, the sandbox and the resumability.

Tools belong to the agent primitive. Anthropic bundles file, bash and web tools into the agent toolset, so a task such as writing a file and counting its lines needs no custom tool definitions. This entry in the agent's `tools` array switches it on:

```json
{"type": "agent_toolset_20260401", "default_config": {"enabled": true}}
```

In the Python SDK, where these calls sit under the `client.beta` namespace, the boolean is written `True`.